Inference hooks, the Claude Enterprise feature that sends prompts and tool calls to an organization's AI security server for an allow or deny verdict, have a lighter and a heavier off control. Setting **Enforce verdicts** to off on the Inference hooks settings page pauses checks, and that page remains usable. Setting **Allow for your organization** to off in **Data and privacy** settings stops every check and also makes the Inference hooks settings unavailable until the switch is on again. Neither choice discards the endpoint configuration, the custom headers or the signing secret.